**People on my team keep saying "stream-first" about our Claude Managed Agents code. What does that mean in practice?**

It is an ordering rule: open the session's SSE (Server-Sent Events) connection before you send any event to the session. In this TypeScript sketch, `openStream` and `sendMessage` stand for your own helpers that open the event stream and post a user message:

```ts
// Correct - open the stream, then send
const stream = await openStream(sessionId);  // opens SSE connection
await sendMessage(sessionId, text);

// Wrong - events emitted before the stream opens never arrive on it
await sendMessage(sessionId, text);
const stream = await openStream(sessionId);
```

The second version fails because the stream delivers only events that occur after it opens. Whatever the session emits between the send and the connection never reaches that stream.